# Design note: putting a proxy between self-hosted runners and `api.anthropic.com`

Claude Code self-hosted environments (public beta, Team and Enterprise plans) run cloud sessions on runners inside your network. If those runners reach `api.anthropic.com` through a proxy, one request needs special handling.

## Why one request is different

Anthropic delivers a session's messages over a single streaming response that stays open. A proxy that holds that response in a buffer, or closes it before forwarding anything, keeps the first message from ever arriving. The session's other requests go through normally, so the visible result is a runner that picks up the session while Claude never answers.

## Requirements for the proxy

The request in question is:

```text
GET https://api.anthropic.com/v1/code/sessions/<session-id>/worker/events/stream
```

- **No buffering.** The response has content type `text/event-stream` and must be forwarded as it arrives.
- **Long lifetime.** The response can remain open for as long as an hour.
- **Generous idle timeout.** By default Anthropic sends a keep-alive at least every 15 seconds, so any idle timeout belongs well above 15 seconds.

## Rejected alternative: longer runner timeouts

Increasing the runner's timeouts fixes nothing. It only extends how long you wait before the runner stops the session. The change has to be made on the proxy, and you verify it by starting a new session and seeing that Claude replies.

## Sessions that are already stuck

A blocked session holds its message as pending, and a runner able to serve the session's owner picks the session up again. Each attempt stalls in the same way until the proxy changes. Archiving the session in claude.ai/code ends the retries.